What should go in the database row? An orchestra librarian's C# tool sends program-note PDFs to Claude, and its developer needs to remember how to point at each one later and whether it will lapse.

Both answers come back from the upload. In the Anthropic C# SDK (12.41.0 or later, no beta header), `client.Files.Upload` from the Claude Files API returns a `FileMetadata` object:

```csharp
FileMetadata meta = await client.Files.Upload(new FileUploadParams
{
    File = File.OpenRead("doc.pdf"),
});
Console.WriteLine($"{meta.ID} {meta.ExpiresAt}");
```

`ID` is the identifier that messages use, for example in `new FileDocumentSource { FileID = meta.ID }`. `ExpiresAt` reports the file's expiry and is `null` when the file has none, so that database column must allow empty values. It deserves a check before reuse, since a message that references an expired file fails.